Can calls go straight to Frankfurt and nowhere else? A developer of a bicycle-rental app asks this while setting up Claude in Amazon Bedrock (`bedrock-mantle`), hoping to skip inference profiles, which route across several regions in a geography.

Direct single-region routing without an inference profile is supported in regions marked "In-region only". Frankfurt (`eu-central-1`) is not among them; it lists Global and EU. Seven regions carry the mark:

- `eu-north-1` (Stockholm)
- `eu-west-1` (Ireland)
- `us-east-1` (N. Virginia)
- `us-east-2` (Ohio)
- `us-west-2` (Oregon)
- `ap-northeast-1` (Tokyo)
- `ap-southeast-4` (Melbourne)

For a European single region, the developer can pick Stockholm or Ireland. Regional endpoints cost 10 percent more than global endpoints, which belongs in the budget.